A scheduler at a meal-kit company was switched off for ten days during a migration, which paused the job that sends security sign-off records to the alerting system. The developer restarting it is about to use the normal "15 days before now" setting.

For the daily re-read of Security posture activities from the Compliance API Activity Feed, a gap changes the starting point. The integration records the start time of every daily re-read that completes. If over a day has gone by since the latest recorded start, the next daily re-read sets `created_at.gte` to 15 days before that start. After a ten-day gap, the window reaches about 25 days back.

A brand-new integration has no recorded start. In that case `created_at.gte` can go back as far as the team needs, and the feed retains activities for 6 years.